**Triage sheet: wait, click or fix, for messages seen while starting with Claude Platform on AWS**

Messages during onboarding to Claude Platform on AWS fall into three groups by the response they need.

**Wait.** A **Sign-up in progress** banner that never changes is behaving as designed. It has no progress bar, and AWS takes a few minutes to provision the account.

**Click.**
- "Signed in as a different account", reached from the setup link: select **Log out and continue** to reauthenticate with the email address that was entered.
- "Not found", shown briefly during the sign-in redirect: dismiss it.

**Fix.**
- "Outbound web identity federation is disabled for your account" is the most frequent setup error, and all requests return it until the account setting is switched on. One run per AWS account clears it:

```bash
aws iam enable-outbound-web-identity-federation
```

- A 403 `permission_error` that cites `sts:GetWebIdentityToken` or `sts:TagGetWebIdentityToken` points to missing STS permissions. Read which IAM principal the message names, then give that principal both actions.

**If the cause is still unclear, recheck the basics.** Apart from federation and IAM permissions, API calls depend on three things:

1. The AWS account is active and subscribed to Claude Platform on AWS.
2. The AWS CLI is installed and configured.
3. A workspace ID is at hand. Workspaces are created from the AWS Console once account setup is complete, and the ID can be looked up under **Workspaces** in either the Claude Console or the AWS Console service page.